The team behind a recipe app wants Claude to turn rambling cooking blog posts into tidy ingredient lists. One engineer proposes diving into prompting tricks right away, although nobody has agreed on what a good list looks like or how to check one.

Anthropic's advice for this position is to hold off on improving the prompt. A developer who is missing defined success criteria, empirical tests or a first draft prompt should spend time establishing the missing pieces first, because Claude's prompt engineering guide assumes that all three are present.

For the criteria and tests, the Claude docs page "Define success criteria and build evaluations" offers tips and guidance. The recipe team would read it, write down what counts as a correct ingredient list, build a way to test outputs against that definition, draft a prompt, and only then begin refining the wording.